**Q: A colleague mentioned "PTC" as a way to make Claude chain tools. What is it?**

PTC stands for programmatic tool calling, a Claude API capability that lets Claude combine several tool calls into one script. In standard tool use, each call is a separate round trip in which the result goes back to Claude before the next call is made. With PTC, Claude writes code that invokes tools as functions.

That script runs in the code execution container, which is the Anthropic-hosted sandbox behind the code execution tool. A sequence such as reading a profile, looking up orders and checking inventory can then be expressed as steps in a single program instead of three separate exchanges with Claude.